Wen wrote a nightly script that serializes each agent transcript entry, reads the same entry back from Postgres, and compares the two strings. It reports mismatches all the time, and she fears the stored conversations are corrupted.

They are probably intact. Her app uses the reference Postgres `SessionStore` adapter from the Claude Agent SDK for TypeScript examples, an adapter that stores session transcripts in a database table. It keeps entries as `jsonb`, a Postgres type that reorders object keys, so an entry can come back with the same content in a different key order.

The reordering is contract-safe, meaning it doesn't violate what the SDK expects of a `SessionStore`, because the SDK never byte-compares entries. Application code should not byte-compare them either. Wen's fix is to stop matching raw strings or bytes and compare the parsed values. The adapter is a reference implementation, not maintained as production code.